**Q: I have my forecasts and a discount rate. How does Anthropic's initiating-coverage skill get from there to a share price?**

The skill's valuation reference, in the equity-research plugin of Anthropic's financial-services repository, first discounts free cash flow (FCF) and terminal value to present value (PV) at the weighted average cost of capital (WACC):

```
PV = Σ [FCFt / (1 + WACC)^t] + [Terminal Value / (1 + WACC)^n]
```

It then bridges from enterprise value to equity value and a per-share figure:

```
Enterprise Value = PV of Projected FCF + PV of Terminal Value
Less: Net Debt (Total Debt - Cash)
Plus: Non-operating Assets
Less: Minority Interest
Less: Preferred Stock
= Equity Value

Price Per Share = Equity Value / Diluted Shares Outstanding
```

The share count in the last line is the diluted one.